**Asking for a time estimate: no setup required**

A time estimate is Claude Opus 5.6's rough prediction of how long its own work will take. No prompt changes are needed to get one, and the question can cover a single task or an entire roadmap. The figure usually assumes that the model is the one doing the work. When people will carry it out, the prompt should say so.